Speakers of English, Spanish, Portuguese, Galician, Catalan, French, Italian, Romanian, German, Dutch, Danish, Norwegian, Swedish, Finnish, Estonian, Latvian, Lithuanian, Polish, Czech, Slovak, Slovenian, Croatian, Bosnian, Serbian, Macedonian, Bulgarian, Russian, Ukrainian, Belarusian, Hungarian, Greek, Armenian, Turkish, Kazakh, Uzbek, Persian, Arabic, Hebrew, Amharic, Swahili, Hindi, Urdu, Punjabi, Gujarati, Marathi, Bengali, Assamese, Tamil, Telugu, Kannada, Malayalam, Thai, Vietnamese, Malay, Indonesian, Tagalog, Chinese (Mandarin), Cantonese, Japanese, and Korean can say their prompts aloud in the Claude apps for iOS and Android. The feature that accepts these languages is dictation, and its non-English support is in beta.